**Minimum Terraform and provider versions for the Enterprise Frontier Safeguards S3 storage file? And what does success look like?**

The Terraform file for customer-owned storage on Amazon S3, part of Enterprise Frontier Safeguards (beta), needs Terraform 1.5 or newer. For the AWS provider, use version 5 or version 6.

You get the file and its commands from the **Create in AWS** step of the **Connect storage** dialog in the Claude Console. When the apply works, it finishes with this message:

```
Apply complete!
```

Terraform also lists the file's outputs. Among them are the name of the bucket, the region it's in, and the ARN of the KMS key that serves as the bucket's default encryption key.